**Review notes: three wrong assumptions in a Linked billing integration**

A team submitted a design for Linked billing, the beta feature that bills Claude API requests to a customer's Claude organization through a connection to one of the team's user profiles. The reviewer flagged three statements.

**"Every approval is handled like a first link."**
This overlooks profiles that already have a connection. Sending a customer to approve for such a profile is approving again, and the code exchange that follows behaves differently depending on how the new approval's scopes compare with the connection's scopes. The handler has to account for both sets.

**"If a scope change hits a server error, the old connection keeps working."**
It might not. When the exchange for a change of scopes answers with a 5xx status, the earlier connection may have ended by then, and customer-billed requests are refused until a new exchange succeeds. The design needs a recovery path: have the customer approve again with the new scopes, and if that exchange returns `invalid_grant`, unlink the customer and have them link again.

**"We'll read the payer from the API response."**
No response contains that information. A billed request that succeeds returns a normal response. The design's requests send this policy, with the beta header `user-profiles-billing-2026-10-01`:

```python
billing_policy={"type": "billing_policy", "bill_to": "user_profile"}
```

Each time the back end sends a request with `bill_to: "user_profile"`, it should write that to the team's own logs. For testing, the customer's Linked platforms page in the Claude Console shows the app's spend this month against the cap within about a minute.